**Q: Has anyone actually confirmed the prefix-check 400 still fires right after compaction? Which models?**

Anthropic has, on Claude Opus 5.5 and Claude Fable 5.2. The failing Claude API requests had two traits: they edited the system prompt or `tools`, and they sent earlier thinking blocks back. Those requests received the 400 error.

Timing did not rescue them. The error also came when the edit was on the first request after a compaction at a token threshold, where compaction is the feature that stops a long loop from carrying its whole history forward.

On these two models, put instruction or tool changes in `messages` where your platform supports it. Adding, removing, or turning off tools in a message is in beta.